Suspending a sandbox pod in the middle of a turn is the failure that the order of collection, record and ack guards against. If a CMA work item were acked first and the dispatcher then restarted, the item would never be delivered again, and the pod with the token would look stale because its claim showed nothing. So the pod collects the item, the pod's UID and worker restart count are then stored on the claim, and only afterwards is the ack sent. `cma-dispatcher` in anthropics/anthropic-cli calls that stored pair the handoff.